**`environment_id`: ID prefixes, inheritance and errors**

`environment_id` determines where Claude Tag sessions run. Two kinds of ID are valid: an active environment (`env_`) or a self-hosted runner pool (`ccpool_`). The nearest level's value applies, and the result is `null` when no level sets one. The Claude Tag API (beta, Claude Enterprise only) returns `404` for an environment or pool that the organization doesn't have and `400` for an archived environment. A restricted pool follows separate rules.